`status` on a Managed Agents session object (beta Claude API) takes one of four values. `"idle"` means the agent is waiting for input, which includes user messages and tool confirmations, and it is the state every session starts in. `"running"` means the agent is actively executing. `"rescheduling"` means a transient error occurred and the session is retrying automatically. `"terminated"` means the session has ended, whether through an error or through completion.